**Avoiding timeouts after switching to Claude Sonnet 5.6**

Requests that time out and interfaces that show no progress are problems to address while moving Messages API code to Claude Sonnet 5.6, a model on which thinking is always on. The starting model makes no difference to whether this step applies. What decides it is how your application is built. Work on progress and timeouts if your client waits for text, if you stream thinking summaries, or if you use LiteLLM.